**Three alternatives that SEP-1730 rejected**

SEP-1730, the Model Context Protocol (MCP) proposal of 2025-10-29 that sorts SDKs into three tiers, turned down several competing designs. Percentage-Based Scoring was rejected as too granular and unable to capture qualitative aspects like support. A Properties-Based System was rejected because multiple overlapping properties could confuse users. No Formal System, meaning the existing ad-hoc approach, was rejected because it creates uncertainty for users. Two further alternatives, a feature matrix only and a latest-version listing only, were also declined.